**A memory that wasn't saved and a skill that looks unchanged**

A marketing coordinator asks Claude, in the Claude tab of Claude Desktop, to remember her campaign naming rules, and the memory isn't saved. That afternoon she updates a brand-voice skill, yet the earlier version still seems to be in use.

Her organization has the managed key `skillScanningEnabled` set to `true`, and two behaviors tied to it match her symptoms. From Claude Desktop v20.12914.0 (2026-12-31), with that value, Claude in the Claude tab didn't save a memory if the security check of its text couldn't be completed. Also, a skill's previous version stays in use while the new one is scanned.

For the memory, an unfinished security check is the cause to consider, and she can ask again. For the skill, she lets the scan finish before judging her edit.